Copywriters at an ad agency have asked for newer models in their headline generator, specifically Claude Fable 5.2 or Claude Opus 5.6. The developer assumes the agency's existing no-storage terms with Anthropic carry over to whichever model is picked.

Those terms are a legacy zero data retention (Legacy ZDR) arrangement for the Claude API, and both requested models are Covered Models, which require 30-day retention unless the organization qualifies to use them with zero data retention. Under Legacy ZDR the rule depends on the model:

* Claude Fable 5.2, 5.1 and 5, and Claude Mythos 5.2, 5.1 and 5, are not available unless expressly authorized by Anthropic.
* Claude Opus 5.6 is available only if the organization is eligible, and not every Legacy ZDR organization is. An organization with an Anthropic account team asks it to confirm.

Alternatively, the agency can enable 30-day retention for one workspace.